**`.claude/workflows/` and `~/.claude/workflows/`**

`.claude/workflows/` and `~/.claude/workflows/` are the two places Claude Code can save a dynamic workflow, a script that orchestrates subagents. The first sits in your project and is shared with everyone who clones the repo. The second sits in your home directory, is available in every project, and is visible only to you. If `CLAUDE_CONFIG_DIR` is set, the personal location becomes the `workflows/` directory under that path. When a project workflow and a personal workflow have the same name, the project one runs.